Credentials written to the runner user's git settings get overwritten if a Claude Code self-hosted runner is still running with `--use-anthropic-git-proxy`, because it rewrites the global git config ahead of every session. An operator leaving the Anthropic git proxy who wants credentials there should therefore stop the runners before editing. The edits are to remove the `$XDG_CONFIG_HOME/git` directory (`~/.config/git` by default) and to replace `~/.gitconfig`, or the file named by `GIT_CONFIG_GLOBAL`, with the operator's own. Self-hosted environments are in public beta on Team and Enterprise plans.